**The `project_tag_keys` paths**

`project_tag_keys` starts the path of four beta endpoints in the Claude Admin API, which deal with project tag keys and the list of values on each key. Relative to `https://api.anthropic.com/v1/organizations/apps`, they are:

```
GET  /project_tag_keys                              List Project Tag Keys
GET  /project_tag_keys/{project_tag_key_id}         Get Project Tag Key
GET  /project_tag_keys/{project_tag_key_id}/values  List Project Tag Values
POST /project_tag_keys/{project_tag_key_id}/values  Add Project Tag Value
```

None of the four creates a tag key. The Admin API can't create tag keys, and it can't create projects either.